When Code sessions in Claude Desktop on third-party (3P) are missing the environment variables saved in the app's settings, have the user restart the app before anything else. A related sign on Mac and Windows is that the built-in browser holds cookies and site data in memory alone. From 20.24353.0, `CLAUDE_CONFIG_DIR` still reaches Code sessions in this state. Both effects occur while the operating system's secure storage (Keychain, DPAPI, GNOME Keyring or KWallet) is unavailable, and a restart can bring it back.